`report.html` is the artifact for per-case detail from a `/claude-api hillclimb` run, the loop that improves a Claude-powered app against a fixed eval. It is regenerated one last time when the loop ends, using either the full builder or the lite builder. A report from the full builder gives access to transcripts in a viewer, while one from the lite builder leads to trace files.